A `timeout_error` ending is possible even for a dynamic workflow run that was doing no work at the time. In Claude Managed Agents (beta), a `user.interrupt` stops the agent's turn without ending any run, and an open run might pause as a result. Pausing does not reliably stop the clock: the run's lifetime might keep passing. A run that stays paused can therefore end with this error. To get it moving again, a client sends a `user.message` asking the agent to continue its runs.